# Team convention: naming and laying out WIF resources

This convention applies to Workload Identity Federation (WIF) resources in a Claude Platform organization. A federation rule ties a federation issuer (an OIDC identity provider, `fdis_...`) to a service account (`svac_...`). JWTs from that issuer that meet the rule's `match` conditions can mint tokens acting as the rule's `target`.

## Names

The platform requires every name to match `^[a-z0-9-]+$` and to be 1 to 255 characters long.

| Candidate | Valid? | Reason |
| --- | --- | --- |
| `gha-deploy` | Yes | Lowercase letters and a hyphen |
| `gha_deploy` | No | Underscore |
| `GHA-Deploy` | No | Uppercase letters |
| `my-org/my-repo` | No | Slash |

Uniqueness is checked across the organization, separately for each resource type. Two rules cannot both be `gha-deploy`, but a rule and a service account can share that name.

## Layout

Keep two groups of rules, each on separate issuers.

**API-managed rules** use the scope `workspace:developer` or `workspace:inference`. These are the only scopes that an OAuth-authenticated caller may create or modify.

**Console-managed rules** use any other scope, such as `org:admin` or `workspace:manage_tunnels`, and are created and edited in the Claude Console. The bootstrap rule, which gives automation its `org:admin` token, belongs here, and its target service account must have `organization_role` equal to `admin`.

The groups get separate issuers because the scope restriction extends to issuers. Once an issuer backs a rule outside the two workspace scopes, OAuth callers cannot update that issuer. Registering a dedicated issuer for the bootstrap rule, named for example `bootstrap-issuer`, leaves the issuers behind workspace-scoped rules updatable through the Admin API.